The Claude Messages API sometimes refuses message threads (beta), and an organization with HIPAA readiness enabled is one example. An application can have the SDK thread helper carry on in that case by dropping the `thread` field from its requests. The value that enables this is `"continue_unthreaded"`, passed at creation as `unsupportedRequestBehavior` in TypeScript or `unsupported_request_behavior` in Python.

```typescript
import Anthropic from "@anthropic-ai/sdk";

const client = new Anthropic();
const thread = client.beta.messages.thread({
  model: "claude-opus-5-6",
  max_tokens: 16000,
  system: "You are a travel planner.",
  unsupportedRequestBehavior: "continue_unthreaded",
});
```